Marcus administers most of the tools at a mid-sized retailer. He opens the settings page to connect the company's AI assistant to Slack and can see the options, yet he cannot finish the process. He suspects a bug.

The cause is his role. Setup for Claude Tag, which is @Claude in a team's Slack channels, takes place at claude.ai/admin-settings/claude-tag, and it must be completed by an Owner in the Claude organization. An Admin can view the setup but cannot complete it.

Marcus holds the Admin role, so he needs to find out who the Owner of the Claude organization is and ask that person to do the provisioning at that address. Anthropic's On-Call Kit includes a ready-made message for this request in its TAG-SETUP.md file, with blanks for the channel, tools, repo and spend limit.